`CLAUDE_CODE_PROMPT_CACHE_TTL` is an environment variable that sets how long the prompt cache of Claude Code's main conversation lasts. TTL refers to the cache's lifetime, which in Claude Code is five minutes or one hour. Once the cache has expired, the next response can be slower and more expensive while it rebuilds. An organization applies the variable by adding it to the `env` block of managed settings. It is the alternative to `DISABLE_PROMPT_CACHING`: caching stays on, and the organization controls the lifetime.